**Next steps after `connection closed before the tool call was answered`**

The Claude Code error `MCP server "<name>" connection closed before the tool call was answered` comes from an HTTP MCP server or claude.ai connector and leaves two paths once you have checked the target service. If the action happened, don't run the tool again, and tell Claude the outcome, because Claude received the error in place of the result. If it didn't happen, ask Claude to run the tool again. No reconnect is needed first, since Claude Code connects again for the next call to one of the server's tools.